**Schema note: a table for storing Claude search result citations**

Our support tool saves each answer from the Claude Messages API (`claude-sonnet-5-6`) along with the citations it makes to our `search_result` blocks, the content blocks that carry our help articles into the request. These are the columns and the reasons for them.

| Column | Type | Comes from |
| --- | --- | --- |
| answer block position | integer | place of the `text` block in the assistant's `content` |
| `source` | string, required | the citation |
| `title` | string, nullable | the citation |
| `search_result_index` | integer | the citation |
| `start_block_index` | integer | the citation |
| `end_block_index` | integer | the citation |

**Rows belong to text blocks.** The API attaches a `citations` array to each `text` block that draws on a search result, so the table is keyed by block and not by whole answer. Linking blocks may produce no rows. A single answer may produce rows for several results, for instance index 0 on its first block and index 1 on its third.

**Only `title` is nullable.** A citation repeats the `source` and `title` of the original block. The `source` is always a string, and the `title` may be null. We skip a column for `type`, since it is always `"search_result_location"` for these citations.

**The three integers work in two stages.** `search_result_index` selects which search result was cited. The other two select a slice of that result's `content` array.

**The index has meaning only for its request.** It counts from 0 over every `search_result` block in order of appearance, across all messages and tool results together. A lookup against only the latest tool result would pick the wrong article, so we store the ordered list of all search results sent with each request.